**Q: We're planning an app where Claude reads a mix of blog posts, long reference docs and academic PDFs through the web fetch tool. How different are those in token terms?**

They span roughly a fiftyfold range. Typical token usage for content retrieved by web fetch on the Claude API:

| Content | Size | Tokens |
| --- | --- | --- |
| Average webpage | 10 kB | about 2,500 |
| Large documentation page | 100 kB | about 25,000 |
| Research paper PDF | 500 kB | about 125,000 |

These are example figures for typical content. Web fetch has no additional charge, so your cost is the standard token price for whatever enters the conversation context. Use these numbers when choosing a value for the tool's `max_content_tokens` limit.